A tech lead runs many Claude Code sessions on one repository, each in its own worktree, and plans to have all of them report progress to one "control room" session. He wants to know how many unread reports that session can hold.

Cross-session messaging fits the plan, because it lets Claude in one session tell another session what landed. The receiving session does have a ceiling: Claude Code queues at most 50 accepted messages for Claude to read. The limit is part of how message loops are throttled, together with per-sender rate limits on repeated messages and the dropping of identical repeats within a short window.

With 50 as the maximum, he can prompt each worker session to send one summary per finished task in place of step-by-step updates. The sessions need Claude Code v2.1.224 or later on macOS, Linux or WSL 2, or v2.1.234 or later on native Windows.